**Q: Before I write code against one of our internal APIs, I'd like to see how other teams call it. Can the Glean plugin for Claude pull that up?**

It can, through the skill named `find-examples`. This skill finds usage examples of an API, a library or a code pattern across your internal repositories. Its intended moment is the one you describe: you are about to implement something new and want to see how other teams use an internal API, library or pattern first. The same skill in the Glean plugin applies whether the thing you are adopting is an API, a shared library or a coding pattern.